**Using a turn-scoped system message to request an update**

Sending a turn-scoped system message, meaning a system message whose scope is one turn, is how an application on Claude Platform can ask a quiet agent to report. It applies when a Claude agent keeps calling tools and says nothing along the way. The application, not the end user, sends the message, and its content is a request that Claude give a progress update. Anthropic shows the technique in the thinking example "Reminding a quiet agent to send progress updates."